**Closing a company's whole Claude Team, Enterprise or API account**

When a company wants its entire account deleted, and not just one person's account within it, only one role can make the request: the Primary Owner. That person contacts Anthropic's Support team. The rule holds for Claude for Work accounts on the Team and Enterprise plans and for Anthropic API accounts, and this kind of request is known as an organization-level account deletion request.